An `update` call in the Anthropic Python SDK replaces the full plugin list of a Claude Tag Bundle, which loads plugins for Claude in Slack (beta Claude Tag API, Claude Enterprise only). To add a second plugin to a Bundle that already has `plugin_01Hq3vX8kZcN2mB7pR4tY9wL`, pass the existing ID together with the new one:

```python
client = anthropic.Anthropic()

result = client.beta.organization.claude_tag.bundles.plugins.update(
    "capp_011CZkZjLP1cWxj5EtMmdgbq",
    plugin_ids=["plugin_01Hq3vX8kZcN2mB7pR4tY9wL", "plugin_01Mr2wP7sU3aJ8vX5cY6nS9t"],
)
```

A request with the new ID alone would remove the plugin that was there before.